`Voice mode needs SoX to record` is a Linux error from Claude Code voice dictation. SoX is an audio recording tool that Claude Code can fall back to, and the error message shows the command to install it, for example:

```
sudo apt-get install sox
```

A related message, `Voice mode needs a microphone, and SoX couldn't open one`, means SoX is already installed but the host lacks an audio capture device, as on a headless server or in a container. The fix there is to run Claude Code on a machine that has a microphone.